A developer at a small software agency is building an assistant that triages GitHub issues for several client companies. Every client has its own GitHub login, and her first plan was to create a separate copy of the assistant for each one, with that client's token baked in.

Claude Managed Agents, reached in the Go SDK through `client.Beta`, separates the two concerns she was mixing. An MCP server is an external service that supplies tools to an agent. The agent, a persistent object holding the model and tools, declares that server by name and URL only, without authentication. The session, created with `client.Beta.Sessions.New`, attaches vaults, which hold the credentials for those MCP server URLs.

She can therefore create one agent that lists `github` at `https://api.githubcopilot.com/mcp/` in `MCPServers`, then pass the appropriate client's vault through `VaultIDs` whenever she starts a session.